**Server-managed settings, MDM policy, or file: which to choose for Claude Code**

Server-managed settings, configured on claude.ai, are the recommended way to deliver Claude Code managed settings when two conditions both hold: the organization is a Claude for Teams or Enterprise organization on claude.ai, and its devices aren't all under MDM. If either condition fails, the administrator uses one of the other two mechanisms, an MDM policy or the `managed-settings.json` file placed at the platform's system path.